**Limits that apply in only some sessions**

Luis supports a research lab that uses Claude Desktop on third-party (3P) with a Claude apps gateway. He set `parentSettingsBehavior` to `"merge"` in the gateway's `code` settings so that Claude Desktop's policy values stay in effect. Yet some sessions in Code, the embedded Claude Code interface, run without those values.

The gateway's setting covers only sessions that get its `code` settings. A session that starts without them follows the device's settings. The lab's devices have Claude Code managed settings, and by default Claude Code then ignores the policy values that Claude Desktop supplies.

Luis needs the value in both places. He keeps it in the gateway's `code` settings and adds it to the Claude Code managed settings on each device, for example in `managed-settings.json`:

```json
{
  "parentSettingsBehavior": "merge"
}
```